A payer or provider with a pile of contracts may want to ask something like "which of these contracts let the buyer terminate for convenience, and on what notice?" and get back an answer with verified citations. Anthropic's anthropics/healthcare repository offers a skill for this inside the Claude for Healthcare plugin, with limits attached: everything in the plugin is experimental, offered as-is for evaluation on test/sandbox systems and not validated for clinical use, and qualified human review is needed before it influences patient-care or coverage decisions. The skill lives at `skills/contracts` and is called Contract Reasoning.